**The `href` spelling rule for `Link` in a Claude Code mod**

The `href` of a `Link`, the link element in a Claude Code mod's interface, has a spelling rule in the Desktop app and the VS Code extension: it has to read the way `new URL(href).href` returns it, apart from a missing `/` after the host. Three spellings break that rule: an uppercase host, a space, and `:443` on an `https:` URL. Any of them makes those apps draw the `Link` as plain text. The terminal is exempt from the rule.

```javascript
Link({ href: 'https://example.com' })      // passes
Link({ href: 'https://EXAMPLE.com/' })     // plain text: uppercase host
Link({ href: 'https://example.com:443/' }) // plain text: :443
```